# Worked example: testing with a pre-registered client in the MCP Inspector

Priya runs an OAuth-protected Model Context Protocol (MCP) server at `http://localhost:3000/mcp` with a tool called `add`. She wants the MCP Inspector to perform the login and call the tool. Her Node.js version meets the Inspector's requirement of 22.23.4+, 24.22.1+, or 26.12.1+.

One option is `--client-metadata-url`, which takes the URL of a metadata document she would host. It would need the Inspector's redirect URI in `redirect_uris`, and the authorization server would have to fetch it. Priya already has a pre-registered client with a secret, so she uses `--client-id` and `--client-secret` instead. She registers the default redirect URI, `http://127.0.0.1:6276/oauth/callback`. Had she needed another one, `--callback-url` would set it, provided it was a loopback address.

```bash
npx @modelcontextprotocol/inspector --cli http://localhost:3000/mcp --transport http \
  --protocol-era modern \
  --client-id <client-id> --client-secret <client-secret> \
  --method tools/call --tool-name add --tool-arg a=2 b=3
```

The `--protocol-era modern` flag selects the 2026-07-28 protocol.

Her first attempt fails with `invalid_target`, an error that can appear when the authorization server rejects the `resource` value. She had registered `http://localhost:3000` without the path. The server's URL must be registered exactly as clients send it, path and any trailing slash included, so she changes the entry to `http://localhost:3000/mcp`.

Before retrying, she recalls that the Inspector keeps tokens and client details between runs and can go on failing after a configuration is corrected. She appends `--relogin` to the command to discard the stored values.